**Invoiced billing doesn't remove the testing stage**

Invoiced billing (Anthropic invoices the organization for API usage, with no prepaid credits) shortens publishing for a Linked billing app, but the app begins in testing like any other. During that stage of this beta Claude Platform OAuth feature, only people on the app's **Test users** list can link their organizations. Each of them has to set a monthly spend cap of $50 USD or less. Testing uses real money.